**MCP tools missing from the startup tool list**

A configured MCP (Model Context Protocol) server's tools can be absent from the list that a Claude Agent SDK session reports at its start. This happens when the server hadn't connected yet and had no cached tool list to fall back on. Only connected servers and cached ones get their `mcp__` tools included. The list in question is the `tools` array of the init message, which Claude Code sends once the first-turn wait for `options.mcpServers` servers is over.